**Before adopting message threads for a mature agent stack, what incompatibilities should I audit for?**

Check four features and two organization settings. Message threads (the beta `thread` field on the Messages API, header `message-threads-2026-08-12`) don't support Message Batches, token counting, compaction, or context editing. Context editing has exactly one exception: `clear_thinking_20251015` with `keep: "all"` is allowed. At the organization level, threads don't support organizations with HIPAA readiness or Inference hooks enabled. Two of the gaps have workarounds. To count tokens, count the full conversation with `system` and `tools`. To compact, write a summary in your code and send it as an ordinary message in a new create request with `system` and `tools`.